`claude gateway`, a Claude Code command, became stricter about policy keys in version 2.1.300. If it meets a `desktop:` policy key that Claude Desktop cannot use from a gateway, it stops at start and names the key. In earlier versions the same situation let the gateway start with a warning.